Timestamps, addresses and identifiers can each be given a string format when Claude must return schema-conforming JSON. For time values there are `date`, `time`, `date-time` and `duration`. Addresses are covered by `email`, `uri`, `hostname`, `ipv4` and `ipv6`, and identifiers by `uuid`. These ten are the string formats supported by structured outputs in the Claude API.